"Applying Existing Tool to New System" is Trap #2 in the scientific-problem-selection skill of Anthropic's Bio-Research plugin, one of five traps against which research ideas are evaluated. According to the skill, an idea such as "Let's use CRISPR in my organism" can be valuable but risks crowding and incrementalism. It works when the user is enabling a field that truly needs the capability. It fails when the tool is already widely applied, because the contribution will then be incremental. The self-check asks whether the application opens new biological questions or just extends existing observations.